# Four habits that assume `MessageParam` is a single type

In the Claude SDK versions for API version `2026-10-21`, `MessageParam` is a union: a value is a user, assistant or system message, and each role has its own type. Several ways of deriving one message or type from another relied on the older design.

**Extending the type (TypeScript, `@anthropic-ai/sdk` v1).** Interfaces can't extend a union, and classes can't implement one. An intersection in a type alias adds the field:

```typescript
// No longer compiles
interface StoredMessage extends Anthropic.MessageParam {
  id: string;
}

// Works
type StoredMessage = Anthropic.MessageParam & { id: string };
```

When only one role is involved, name its type, such as `UserMessageParam`.

**Rebuilding through a builder (Java v3).** `toBuilder()` is gone, and so is `MessageParam.builder()`. Create the message with the factory method for its role. `MessageParam.ofUser("Hello, Claude")` replaces the v2 chain `MessageParam.builder().role(MessageParam.Role.USER).content("Hello, Claude").build()`, and `ofAssistant` and `ofSystem` cover the other roles.

**Using `with` on the message (C#, `Anthropic` v13).** You can read `Role` and `Content` on the union but not set them. Get the role's class through `TryPickUser`, `TryPickAssistant`, `TryPickSystem`, `Switch` or `Match`, and apply the `with` expression to that. When you only need the role, compare `message.Role.Value()` with a `MessageParamRole` value such as `MessageParamRole.Assistant`, or with a `BetaMessageParamRole` value in beta.

**Copying by assignment (Go v2).** In v1 the message was one struct, so setting `duplicate.Content` on a copy changed just the copy. A v2 copy points to the same message as the original, and writing to `duplicate.OfUser.Content` alters both. To hold different content separately, build a new value:

```go
anthropic.MessageParam{OfUser: &anthropic.UserMessageParam{
	Content: blocks,
}}
```